Before reading a single comment from library patrons, a branch librarian writes three headings on a whiteboard: hours, staff and collections. He plans to file every comment about the new booking app under one of them. Affinity mapping, the note-grouping method taught by the synthesize-research skill in Anthropic's product-management plugin, works the other way around. Categories are not defined in advance; they emerge from the data as similar notes are grouped.

Two more rules from the skill apply to him. Each note holds one observation only, so a patron's comment that mentions both a confusing calendar and a helpful reminder becomes two notes. Notes should also move freely between clusters, because in the skill's words, "The first grouping is rarely the best." He erases the headings, splits the mixed comments, and regroups as he reads.